**Q: Our organization would rather deny some requests automatically than keep pending them. How do we get the anthropics/healthcare Prior Authorization Review Skill to recommend that?**

You enable Strict Mode by editing the skill's `references/rubric.md`, whose default policy, Lenient Mode, pends problem cases instead of denying them. The edit has two parts. First, change the Action column of the decision table from PENDING to DENY for three problems: provider NPI not verified, invalid codes, and required criteria rated NOT_MET. Second, update Step 3 of the part headed "How to Apply These Rules" to match. The skill still generates draft recommendations only. Professionals must review and confirm them, and the payer organization remains fully responsible for final authorization decisions.